"Did the agent give up?" A developer of a meeting-room booking assistant on Claude Managed Agents sees agent work stop before any answer, just as the company's own calendar function was needed.

The agent hasn't given up. In OpenTelemetry traces from the Claude API, an `anthropic.session.turn` span with the stop reason `requires_action` marks a turn that ended because the model asked to use a custom tool, here the calendar function.

The continuation is recorded separately. The Anthropic SDK's session tool runner runs the tool and sends its result by calling `sessions.events.send`. That result starts a second turn, and the new `anthropic.session.turn` span sits under the span of that send request. To follow the booking, she should look past the first turn to the later `anthropic.sessions.events.send` request and open the turn beneath it.